# Design note: the identity that reads cloud secrets for the self-hosted Agent Proxy

Claude Code's self-hosted Agent Proxy can fetch secret values from AWS Secrets Manager (`aws-secretsmanager:` material) or Google Cloud Secret Manager (`gcp-secretmanager:` material), where `material` is the value source of an entry in its secrets file. It does so under a cloud identity that should be narrowly scoped.

**Which identity.** On an AWS VM it is the instance profile, unless another source supplies one; in Kubernetes, the proxy's pod gets its own IAM role through EKS Pod Identity or IAM roles for service accounts (IRSA). On a Google Cloud VM it is the attached service account, unless a credential file names a different one; in Kubernetes, Workload Identity lets the proxy read as its Kubernetes service account's identity.

**What it is granted.**

* AWS: `secretsmanager:GetSecretValue` limited to those secrets, plus `kms:Decrypt` on a customer managed key.
* Google Cloud: the Secret Manager Secret Accessor role limited to those secrets, and the `cloud-platform` scope on the VM.

**Why nothing more.** Every process on the VM can use the same identity, so for secret manager material it should hold no other grants. Workload Identity has a similar exposure: verify that nothing else can run as that namespace and service account in any cluster that shares the workload identity pool.

**Overlap with session access.** An `identity: aws_credentials` entry or an `identity: gcp_access_token` entry makes sessions' calls use the identity that reads these secrets. Where such an entry exists, apply the AWS or Google Cloud limits for it, and leave Secrets Manager, Secret Manager and other risky hosts out of the entry.